Limiting a Claude Enterprise custom role's use of Jira, Slack, or Google Drive, down to individual tools, isn't done with capabilities, because those govern only the features built into Claude. Apps and services that the organization has connected get their own controls. In the role editor, they appear on the Connectors tab, alongside the Capabilities tab and the Permissions tab, and they are called connector permissions.